Speeches from a wedding-toast writing app sometimes come back far too formal. The app's Python developer already traces her Anthropic SDK calls with OpenTelemetry, yet the trace records hold none of the text, so she has been printing each prompt to a separate log and matching timestamps by hand.

The missing text is the default behavior. Each record, called a span, follows the SDK's content mode, and that mode starts as `metadata_only`, which excludes prompts and responses. Switching it to `content` puts both into the spans. She can set `traces.content_mode` in code:

```python
from anthropic import Anthropic

client = Anthropic(open_telemetry={"traces": {"content_mode": "content"}})
```

Alternatively, she can leave the code alone and set `ANTHROPIC_OPEN_TELEMETRY_TRACES_CONTENT_MODE=content` in the environment. That variable is overridden if she passes `open_telemetry` to the client. Each span also has a content limit, 0.75 MB by default.